**Q: How do I get rid of `This session is still open somewhere else` in the Claude Code extension for VS Code? I'm not even sure I have it open anywhere.**

The message appears when another Claude Code process holds the conversation, and the fix depends on where that process is.

If you do have the conversation open elsewhere, exit `claude` in the terminal where it's running, or close the conversation in the other VS Code window.

If nothing else is open, wait about 10 minutes. A process from before the VS Code extension restarted usually ends within that time.

Click **Open here anyway** only after the other process has ended, because using a conversation in two places can mix up its messages.